A solo lawyer is back from two weeks away and wants to see every engagement on her plate at once, including which one her assistant is currently set to. In Anthropic's claude-for-legal product-legal plugin, each engagement is a "matter" with its own folder, and this command gives the overview:

```
/product-legal:matter-workspace list
```

The matter-workspace skill tells Claude to enumerate `matters/*/matter.md`, read each file's front-matter or first few lines to extract the status, and print a table:

```
| Slug | Client | Matter type | Status | Opened | Active |
|---|---|---|---|---|---|
```

A slug is the matter's short lowercase, hyphenated name. The currently active matter is marked with `*`. If she has closed matters in `_archived/*`, they appear under a separate "Archived" heading. The command needs matter workspaces to be enabled, and they are off by default.